**Q: My impression is that TestDino's testdino-runs skill only filters by git details like branch, commit and author. Am I missing anything?**

You're missing six more. Branch, commit and author are on the list, but the testdino-runs skill, part of the TestDino plugin in the anthropics/claude-plugins-community GitHub repository, names nine common filters taken from the TestDino docs:

- branch
- time interval
- author
- commit
- environment
- status
- browser
- error category
- tags

Beyond the git details, then, automated test results can be narrowed by time interval, environment, status, browser, error category or tags. The skill's short description mentions seven of the nine. Time interval and error category show up only in its fuller list of common filters.